Editing files locally in a project, installing the dependencies recorded in the lock file, and making read-only requests are ordinary development tasks, and Claude Code can carry them out hands-off without being stopped. They get through because the model that screens Claude's actions for overreach treats them as everyday work. That model is the classifier behind the Auto permission mode, whose block and allow lists are still evolving.